**Is there anything in the Claude marketplace for passing a chunk of work off to a different coding agent?**

Yes. Delegating to Agents is a plugin listed in the Claude marketplace for that purpose. It hands bounded work, meaning a task with defined limits, to another AI agent that runs as a CLI (command-line interface) or a TUI (text-based user interface). The listing names five such agents: Codex, Cursor, Pi, Claude Code and Hermes. Claude Code appears in that list alongside the other four, so it is one of the agents that can receive delegated work. The plugin's marketplace page has an "Add to Claude" link for adding it.